**Unexpected non-user rows in a per-user report**

A Claude Enterprise team rebuilding its per-user usage or cost report on the beta Usage and Cost Analytics API may see identities that are not users, plus a row with `actor: null` that holds usage attributed to nobody. Those rows appear when results are grouped by actor (the requesting identity) with no type filter. Matching the users-only output of the legacy `user_usage_report` and `user_cost_report` takes the `actor_types[]` filter as well:

```
GET /v1/organizations/analytics/cost?starting_at=2026-09-01T00:00:00Z&ending_at=2026-10-01T00:00:00Z&group_by[]=actor&actor_types[]=user_actor
```